A developer building a catering order tool on the Model Context Protocol (MCP) remembered an annoying limit. His form could start with a yes-or-no question already answered, but the delivery note, guest count and menu choice always began empty.

That limit belonged to MCP elicitation, the feature through which a tool asks the user for information on demand. Originally only `BooleanSchema` supported default values in elicitation requests. SEP-1034, created on 2025-07-22 and now Final, added default support to the other primitive types: `StringSchema` for text, `NumberSchema` for numbers and `EnumSchema` for a choice from a list.

His delivery note, guest count and menu choice can therefore each carry an optional `default`. Since SEP-1034 records the design as accepted and does not reflect later changes, he should confirm the requirements in the current MCP specification.